**Q: We run our team on Discord. Am I right that the Enterprise Search plugin comes with Slack for chat, but Discord is still a listed alternative?**

Yes, on both counts. For the chat category, written `~~chat` in the plugin's files, the Enterprise Search plugin in anthropics/knowledge-work-plugins includes a Slack server. Its CONNECTORS.md names two other options for chat: Microsoft Teams and Discord. Slack is the only included chat server, so Discord is an alternative rather than part of the pre-configured set. The plugin treats chat as a category, and any chat tool with an MCP server (the connector that links a tool to the plugin) works in it.